**Q: Quick check on the Zoom plugin's C++/CLI checklist: pin the array when sending to native code, copy when bringing data back?**

Yes. The wrapper checklist in the UI Integration Guide for Zoom Video SDK Windows (partner-built Zoom plugin, Anthropic's knowledge-work-plugins repository) specifies `pin_ptr` for managed-to-native arrays and `Marshal::Copy` for native-to-managed arrays. Strings cross the boundary with `marshal_as<std::wstring>` or `gcnew String()`. For callbacks, native handler classes hold the managed wrapper through `gcroot<T^>`, which keeps the garbage collector from moving or collecting it while native code holds a reference. The checklist also says to expose callbacks as C# events and to document both which thread callbacks fire on and the events' threading requirements.